**What passing tests do and do not show about a commerce-agents platform move**

Before depending on Bedrock, Vertex AI, Foundry or a gateway, a team using Anthropic's commerce-agents should hold a live conversation there, because the repository's tests carry no cloud credentials and never hold one themselves. What they verify is wiring. The two deploy dry runs are executed by `scripts/verify_all.py`. The checks that the two Messages API runtimes bind every platform client, built with placeholder credentials, and that every platform environment lands in `ClaudeAgentOptions` for the two SDK runtimes, live in `tests/test_platform_seams.py`.